**Worked example: two hires under the international-expansion skill**

Suppose a company plans to hire a sales rep and an engineer in a new country and uses the international-expansion skill from the employment-legal plugin in Anthropic's claude-for-legal repository.

The skill first directs Claude to `~/.claude/plugins/config/claude-for-legal/employment-legal/CLAUDE.md` for the jurisdictional footprint, escalation table and existing expansion notes, and for the role-dependent work-product header under `## Outputs`.

Intake follows in one block, after which Claude is to wait. The user names the country and replies: two hires in 12 months, a start date soon, no local entity, no prior use of an EOR (employer of record), tax and finance not yet involved, no local outside employment counsel, a market test. The executive sponsor is left blank. The skill treats such gaps as useful data. It also explains why it asks about roles: a sales rep closing deals creates different legal exposure than an engineer writing code.

Measured against the skill's six-factor table, few hires, a short runway and a market test all point toward an EOR, whereas more hires, a longer runway and a long-term presence would point toward an entity. Three factors remain. An acceptable EOR markup, low control needs and lower IP sensitivity favor the EOR. Scale that makes an entity more efficient, a wish for a direct employer relationship and higher IP sensitivity favor an entity.

The sales rep triggers the permanent establishment (PE) flag, which covers sales, business development, account management and anyone with authority to negotiate or sign contracts for the company. The skill's warning is that such a role may create a taxable permanent establishment even before a legal entity exists. It classes this as a tax question, for tax counsel to assess before the first hire.